# Design note: four April 2026 Claude Code releases seen from an administrator's desk

An administrator who controls how Claude Code runs across a team gained several controls between versions 2.1.89 and 2.1.92. Each one is recorded here with the release that delivered it.

**Startup on fresh policy.** Version 2.1.92 (April 4, 2026) introduced the policy setting `forceRemoteSettingsRefresh`. With it set, the CLI held startup until it had freshly fetched the remote managed settings. The design was fail-closed: a failed fetch made the CLI exit.

**Inline shell execution.** The `disableSkillShellExecution` setting arrived in 2.1.91 (April 2, 2026). It turned off inline shell execution in three places: skills, custom slash commands and plugin commands.

**Linux sandbox.** Blocking of unix sockets for sandboxed commands was restored in 2.1.92, because that release shipped the `apply-seccomp` helper in the npm build and in the native build.

**Permission checks.** Release 2.1.90 (April 1, 2026) put `.husky` on the list of protected directories for acceptEdits mode. It also hardened the permission checks of the PowerShell tool, and one of the fixes closed a bypass that used a trailing `&` to start a background job. For DNS cache privacy, `Get-DnsClientCache` and `ipconfig /displaydns` were taken off auto-allow, the set of commands that run without a prompt.

**Transcript persistence.** Before 2.1.89 (April 1, 2026), writing `cleanupPeriodDays: 0` in settings.json silently stopped transcripts from being persisted. That release began rejecting the value with a validation error, so a settings file that still carried the zero needed correcting.

Running `claude --version` on a machine shows the installed version, which can be compared with the version numbers above.